**Reading one entry from `connector_request_blocks`**

`connector_request_blocks` is the Connectors API resource for connectors that a Claude Enterprise organization has blocked from member requests. `GET /v1/organizations/connector_request_blocks` lists them. To fetch one, append the block's `directory_connector.id`, not a connector's `id`; request paths follow the same rule.

```bash
curl --fail-with-body -sS \
  "https://api.anthropic.com/v1/organizations/connector_request_blocks/$DIRECTORY_CONNECTOR_ID" \
  -H "x-api-key: $ANTHROPIC_COMPLIANCE_ACCESS_KEY" \
  -H "anthropic-version: 2026-10-21" \
  -H "anthropic-beta: ce-connectors-2026-09-16"
```

The API is in beta and unavailable with HIPAA readiness enabled. The Compliance Access Key needs `read:compliance_org_data` and works only while the Compliance API is on.